# Code review: sending pasted material through the TypeScript Agent SDK

A pull request builds an `SDKUserMessage`, the TypeScript Agent SDK's user input type, from a prompt box. Here `stackTrace` is a pasted string and `screenshotBlock` is an image content block.

```typescript
const message: SDKUserMessage = {
  type: "user",
  message: { role: "user", content: "/srv/app crashes on start, trace attached" },
  parent_tool_use_id: null,
  pasted_content: [stackTrace, [screenshotBlock]],
};
```

**The screenshot will be lost.** Each `pasted_content` entry is one paste, given as a string or an array of content blocks, but blocks other than text are ignored. Images and documents go in `message.content`. The stack trace is fine: Claude Code appends each entry's text after the typed text, in order, and may wrap it in `<pasted_content>` tags. Watch the count, because more than 1,000 entries plus inner content blocks makes Claude Code ignore the entire field. The field needs Agent SDK v0.3.277 or later.

**The text begins with a slash.** This is a path, not a command. Adding `client_composed: true` delivers the text as written: nothing starting with `/` runs as a command, and `@path` mentions aren't expanded. The SDK sets it on every message while the `verbatimPrompts` option is on. It requires TypeScript Agent SDK v0.3.280 or later and Claude Code v2.1.248 or later.

**Consider pastes in mid-sentence.** When the pasted text is already part of `message.content`, list it in `inline_pastes`, one string per paste (TypeScript Agent SDK v0.3.280 or later). Claude Code may tag each one where it stands, so Claude can distinguish it from the user's own words. Only the first 100 non-blank entries count. With several text blocks, a paste is wrapped only if it sits in the last text block or fills a whole block.